Closing a per-request transport when its HTTP response closes is arranged before any MCP message is processed in one Express pattern for remote servers. The cleanup is `res.on('close', () => transport.close())`, followed in order by `await server.connect(transport)` and `await transport.handleRequest(req, res, req.body)`. That sequence comes from the Streamable HTTP example in the Node/TypeScript guide of Anthropic's mcp-builder skill, which is limited to projects that already use SDK v1.

```typescript
app.post('/mcp', async (req, res) => {
  const transport = new StreamableHTTPServerTransport({
    sessionIdGenerator: undefined,
    enableJsonResponse: true
  });
  res.on('close', () => transport.close());
  await server.connect(transport);
  await transport.handleRequest(req, res, req.body);
});
```